**Claude Connectors: named integrations**

Claude Connectors are Model Context Protocol (MCP) servers that a user can connect to from inside Claude. Anthropic's article "What is Model Context Protocol?", dated October 31, 2025, names several of them along with their uses: Notion for workspace documentation, Linear for issue tracking, Stripe for payment data, Canva and Figma for design assistance, Hubspot for automating CRM tasks, and Sentry for error tracking. The list is not complete, since Anthropic adds that there are many more.